An engineer at a language-learning startup needs to turn a theme into a short audio dialogue. Claude can write the dialogue for her, but producing sound and uploading the file are jobs for other software, and she wonders whether that rules out treating the whole thing as one pipeline.

It doesn't. A chaining workflow, which breaks a large task into smaller subtasks run in order, can include non-LLM processing between tasks, meaning steps handled by ordinary code or tools instead of a language model. Not every link has to be a Claude request, and this in-between processing is optional.

Her chain can alternate: Claude drafts the dialogue, her own code counts the words, Claude revises the draft to the right length, a text-to-speech tool produces the audio, and a script uploads it to the app.